A junior developer at a brokerage has written his spreadsheet request as one long paragraph that mixes holdings, risk figures and advice. He wants control over what lands on which tab and in what order.

The portfolio prompt for Anthropic's Excel skill (`xlsx`) in the Claude Cookbook notebook "Claude Skills for financial applications" gives him a layout to copy. It names each sheet, divides it into labeled sections with their data placed underneath, and ends with a formatting request. In outline:

```text
Create a portfolio analysis Excel workbook with 2 sheets:
Sheet 1 - "Portfolio Overview":
Section 1 - Holdings (top of sheet):
Section 2 - Portfolio Summary:
Sheet 2 - "Sector Analysis & Risk":
Section 1 - Sector Allocation:
Section 2 - Key Risk Metrics:
Section 3 - Rebalancing Recommendations:
Apply professional formatting with clear sections and headers.
```

In the notebook this prompt is a Python f-string, and the configured model is `claude-sonnet-5-5`.